**Q: I'm treating every Compliance API text block with `added_as_context: false` as something the user typed. Safe assumption?**

It isn't. In text blocks returned by the Claude Compliance API's Get chat messages endpoint, `added_as_context` is true when the block was added to a human message as context for the assistant, meaning the user did not type it in the message box. The reverse does not follow: false does not mean that the user typed the text.

The field defaults to false and is always false in three cases:

- on the last text block of a message
- on assistant messages
- on messages sent before 2026-10-09

A true value tells you the text was not typed in the message box. A false value leaves the question open.